A board-game publisher's developer hoped to show designers a live feed of the automated reviewer's thoughts while it checks a rulebook draft. He parses the events that arrive mid-review and finds no text in them.

That is expected in Claude Managed Agents (beta, header `managed-agents-2026-04-01`). The grader, which evaluates the agent's artifact against a rubric, keeps its internal reasoning opaque. Its heartbeat only signals that it is working:

```json
{
  "type": "span.outcome_evaluation_ongoing",
  "id": "sevt_01ghi...",
  "outcome_id": "outc_01a...",
  "iteration": 0,
  "processed_at": "2026-03-25T14:02:10Z"
}
```

Written feedback comes later, in the `explanation` field of `span.outcome_evaluation_end`. It summarizes which criteria passed or failed, or confirms that the rubric is satisfied, with text such as "All 12 criteria met: ...". The tool can show an activity indicator on each heartbeat and display `explanation` when the end event arrives.